A 3D-animation studio's agent on Claude Fable 5.2 starts slow render jobs as async tools and keeps working while they run. Partway through, the Claude API compacts the conversation at a token threshold. The developer wants to clean up everything stored before that point.

Most of it no longer takes part in the prefix check, the comparison between what precedes a thinking block now and what preceded it originally. After a threshold compaction block, the API compares `system`, `tools`, and only the messages from that block on.

Async tools add an exception. The API also compares each tool call that was still running at the compaction block, along with that call's last result before the block. A render that was unfinished at that moment must keep its call and latest result unchanged. On Claude Fable 5.2, a failed check returns a 400 error when `prefix_mismatch_behavior` is unset.